How many words fit in 1M tokens depends on the generation of the Claude model. An estimate of about 750k words applies to models that predate Claude Opus 4.7. The figure drops to roughly 555k words, or around 2.5M Unicode characters, on the current tokenizer, which arrived with Claude Opus 4.7. A developer who reuses the older 750k estimate for a model on the current tokenizer will overestimate how much text a 1M-token context window holds.